**Planning memo: sizing a due diligence run on the Claude API**

**Intake.** The seller's folder holds PDFs, Word documents and text files. Our prototype extracts text from PDFs only. Real legal collections arrive in varied formats, so the extraction pipeline has to convert every file format we expect to receive before the run starts.

**Method.** We plan to use meta-summarization: split each agreement into chunks, summarize the chunks one by one, then merge those summaries. The Python splitter is:

```python
def chunk_text(text, chunk_size=20000):
    return [text[i : i + chunk_size] for i in range(0, len(text), chunk_size)]
```

A driver with the signature `summarize_long_document(text, details_to_extract, model="claude-opus-5-6", max_tokens=16000)` runs a per-chunk function, `summarize_document()`, on each piece. It then makes one closing `client.messages.create` request to Claude Opus 5.6 to combine the chunk summaries.

**Call count.** The chunk size is measured in characters, which makes the count easy to calculate.

| Document length | Chunk calls | Merge calls | Total |
| --- | --- | --- | --- |
| 60,000 characters | 3 | 1 | 4 |
| 110,000 characters | 6 | 1 | 7 |
| 300,000 characters | 15 | 1 | 16 |

The 110,000-character case ends with a shorter chunk of 10,000 characters. Two hundred agreements of 300,000 characters would need 3,200 calls.

**Schedule.** Claude might need up to a minute to generate a summary of a long document with many tokens. With a collection this large, we intend to send API calls in parallel so that the batch completes in a reasonable timeframe.

**Open item.** We have not yet set the degree of parallelism. The maximum number of simultaneous calls is determined by Anthropic's rate limits, and someone needs to check them before we fix the number.